**Trusting a workspace in Claude Code, with or without a dialog**

To make Claude Code apply project allow rules it ignored because "this workspace has not been trusted", start `claude` interactively in that directory once and accept the trust dialog. A non-interactive run with `-p` never presents the dialog, so trust has to be recorded by editing a file instead. Open `~/.claude.json`, take the `projects` key exactly as the warning prints it (for example `projects["/Users/you/project"]`), and set its `hasTrustDialogAccepted` entry to `true`.